**Questions and answers: the minutes after an app is unlinked from a Claude account**

These answers apply to Sign in with Claude, a Beta Service whose endpoints, parameters and behavior can change.

**What exactly gets unlinked?**
The sign-in connection. This is the record of a lasting link between an OAuth app and a user's Claude account, and it allows the app to get new ID tokens without asking the user to sign in again.

**Who can end it?**
Both parties can: the app's developer or the user. The effect on the user's tokens is the same whichever of them does it.

**Do all tokens die together?**
No. Each kind follows its own schedule. The refresh token fails at once. The access token stops working within a few minutes. The ID token remains valid until it expires, which is 10 minutes after it was issued.

**So an ID token issued at 14:00 survives an unlink at 14:03?**
Yes. It stays valid until 14:10, its normal expiry.

**We unlinked the wrong person. Can we restore the link?**
An unlink can't be undone. The only way back is for the user to sign in and approve offline access, the permission that lets the app keep its access. That sign-in makes a new connection; the old one does not return.

**Is an unlinked user locked out of the app?**
No. Unlinking does not block anyone, and the user's `sub`, the claim in their ID token that the Console displays as **Identity**, stays the same. An app that wants to refuse future sign-ins has to block that `sub` itself.

**Does Anthropic tell the app when a user unlinks?**
It sends no notification. A refresh that returns `invalid_grant` means the app should treat the user as signed out, although an expired or replaced refresh token produces the same error.